**Setup is finished but a repository is still missing**

Sometimes the GitHub setup steps are complete and a repository still isn't in the list that Claude Code Projects shows. The next place to look is GitHub itself. Open the installation of the Claude GitHub App, which for a personal account is reached from github.com/settings/installations, and verify that the repository you want is among those under **Repository access**. The Projects feature is available in public beta to people on Pro, Max, Ultra, Team, and Enterprise plans.